After a batch of parts fails inspection, a supplier quality engineer suspects the vendor is at fault. Before anyone acts on that, she wants it clear whether the finding is a signed decision or only a working theory.

In the Claude for Manufacturing plugin (repository anthropics/claude-plugins-official), this finding travels in the supplier-caused flag contract, `supplier-caused-flag.md`, which `root-cause-capa` emits and `supplier-quote-request` consumes. The plugin's handoff contracts define such shapes between skills, and their rules say that where a chain gates before a handoff, the payload carries who approved it and when. The contracts README says this matters most for the supplier-caused flag, because that determination is commercially significant. With the approver and time in the payload, the consuming skill can distinguish an approved determination from a draft without inferring it from context.